In a running-coach app, athletes can go back and correct a message they sent earlier, such as a mistyped race time. The backend overwrites that message in the stored history and resends everything, the model's saved reasoning included. On Claude Fable 5.2, the next call returns a 400 error.

Each Messages API request to Claude Fable 5.2 gets a prefix check. It fails when `system`, `tools` or earlier messages were changed mid-conversation and thinking blocks, which carry the model's reasoning, are then sent back. An overwritten message is that kind of change. Sending the correction as a new message at the end leaves the earlier turns as they were.

A team coming from Claude Opus 5.5 should test for failing requests before switching. Code that already passes the prefix check on Claude Opus 5.6 needs no retest, because Claude Fable 5.2 looks for the same edits.